On Amazon Bedrock, a computer use application that runs Claude Sonnet 5.5 or Claude Opus 5.5 has a tool to swap before adopting Claude Opus 5.6: switch to the toolset and stop sending `computer_20251124`. Messages API code on older models has a broader job. If you start from Claude Sonnet 5 or Claude Opus 4.1, 4.5, 4.6, 4.7, 4.8, or 5, your agent loop needs an update along with the move to the computer use toolset.